**Q: I've been burned before by a package whose listed license turned out to be wrong. I assume the ip-legal `oss-review` skill is meant to look past the metadata?**

It is. The skill, in Anthropic's claude-for-legal repository, tells Claude to read each package's actual license text and not just its metadata. It gives two reasons. LICENSE files can be wrong: the file may say MIT while the headers say GPL, or the README may claim Apache when there is no license file. Package manager metadata can also be stale. A missing license file or a conflict between the license file and the headers puts the package in the skill's "other / custom / unknown" bucket, which is not treated as permissive by default.